**Q: Can I let sales build decks in Claude without also letting them write docs? And would they still be able to read docs from other teams? We're on Enterprise.**

Yes to both. Claude Enterprise custom roles treat these as two capabilities. Slides lets members create slide decks with Claude Slides, and Docs lets members create docs with Claude Docs. Give the sales group a custom role with Slides on and Docs off, and check that no other role they hold grants Docs.

Reading isn't affected. Members without Docs can still open docs shared with them, and members without Slides can still open decks shared with them. This setup only takes effect for members whose role is set to "Custom."